Digits, a finance plugin in the Claude plugin marketplace, covers recurring work as well as questions about financial data. Its listing says that users can configure Claude to automate recurring tasks, and it gives three examples: weekly cash summaries, burn rate alerts and board-ready reports. The user does the configuring, and the plugin provides Claude with a live data feed of that user's Digits financials.